An ID of the form `skill_*` comes back after a developer uploads a self-authored directory to a workspace for Claude Managed Agents (beta), and that ID is what gets referenced when attaching the result to an agent. The directory must contain `SKILL.md`, may include supporting files, and can be sent zipped or file by file. Such a directory is called a custom skill. The Skills API upload is not the route on Amazon Bedrock, where folders provide skills.